On Mastodon, content warning (CW) text, the treatment of sensitive media, local expectations and true confidentiality boundaries are separate matters. Telling them apart, and drafting content warnings that are accurate and respectful, is the listed purpose of mastodon-content-warning-review, one of the 12 skills in the Claude marketplace plugin Mastodon Posts Skills - Automations.app.